**A teammate edited a channel right after my script read it, my write went through, and no conflict was raised. Bug in the Claude Tag API?**

That's expected behavior. In the Claude Tag API, a beta for Claude Enterprise organizations, a change that finishes between your read and your write doesn't cause a `409`. Your teammate's edit was complete before your write began, so it didn't trigger one.

A `409` with no error code means that something else changed or removed the resource while your request was running. When you get one, read the resource again and resend the change if you still need it. If the `409` response holds `error.details.error_code`, look that code up in the API's list of error codes instead.